`You are not signed in to Google Cloud` and `You are not signed in to Microsoft Foundry` are Claude Code messages of in-app cloud provider sign-in. They mean the developer must sign in a second time with `/login`, or, for VS Code users, with `claude auth login --organization-gateway` in a terminal. The same step applies to messages that begin with:

* `Your sign-in to Google Cloud has ended`
* `Your sign-in to Microsoft Foundry has ended`
* `The request to renew your sign-in to Google Cloud was refused`
* `The request to renew your sign-in to Microsoft Foundry was refused`